**Q: How does Anthropic's sample code explain recorded screenshots to Claude during workflow playback?**

The `generate_playback_context(steps)` function in Anthropic's article "Best practices for computer and browser use with Claude" (May 13, 2026) returns a `<demonstration_context>` block. It lists the recorded steps in the form "Step N: description". It then explains that each screenshot shows the screen when an action was taken, that blue circles mark the user's clicks, that the highlighting is not part of the actual interface, and that Claude's own screenshots will lack the markers. The step list is built like this:

```python
steps_description = "\n".join(
    f"Step {i+1}: {step.description}"
    for i, step in enumerate(steps)
)
```

The screenshot notes read:

```
ABOUT THE SCREENSHOTS:
- Each screenshot shows the screen state when an action was taken
- BLUE CIRCLES mark where the user clicked — these are recording annotations
- The blue highlighting is NOT part of the actual interface
- Your own screenshots will NOT have these markers
```